**Reading what applies in a channel**

Reading what applies in a channel is a debugging step offered by the Claude Tag API, which is in beta and available to Claude Enterprise organizations only. The result shows each setting that applies in a Slack channel along with where it comes from. Like other Claude Tag API calls, the request needs an Enterprise Admin API key in the `x-api-key` header and the beta header:

```text
anthropic-beta: experimental-claude-tag-2026-10-21
```